New product squads form every quarter at a payroll software vendor, and the onboarding script creates their chat channels and GitHub teams. One step stays manual: an admin edits which repositories and plugins the squad's Claude Tag setup includes.

The Claude Tag API can take over that step. On December 3, 2026, it gained endpoints that read and replace the GitHub repositories in an Access bundle, and endpoints that read and replace the bundle's plugins. They were released in beta for Claude Enterprise organizations, with this beta header:

```
experimental-claude-tag-2026-10-21
```

The onboarding script sends that header on its calls. Because the two operations are read and replace, it can read what the bundle holds, work out the repositories and plugins that the squad should have, and then replace them.